How dictation delivers a prompt to Claude

Dictation in the Claude mobile apps works in two steps. First, the words that the user speaks are converted to text. Second, that text is used to prompt Claude exactly as if the user had typed it out. The prompt is therefore the transcribed text, meaning the written version of what the user said.